**Q: I figured Claude was only good for writing the fundraising letter itself. Does it do more than copy for a campaign?**

Drafting is just one of four stages in Claude Academy's nonprofit marketing tutorial, "Plan a year-end campaign with Claude," which uses Claude Cowork across the whole campaign:

1. **Planning:** Claude builds a plan that fits the operations lead's five hours a week.
2. **Drafting:** it writes the appeal in the organization's voice, after checking that the parent in the story agreed to share it.
3. **Flagging issues before sending:** it marks the tax wording for an accountant to confirm and says it can't find a source for one impact number.
4. **Reporting:** after the campaign, she gets a short board deck built from the results.